**Q: `/code-review` used to nag me about duplicated code and cleanups. Now it's quiet on those and tags things "Nit". Did I break my Claude Code setup?**

Your setup is probably fine. Claude Code 2.1.328 (November 19, 2026) changed `/code-review` on most models to report only bugs and CLAUDE.md violations. For reuse, simplification and efficiency cleanups, run `/simplify` instead.

The tags came in the same release. On most models each finding is marked Important, Pre-existing or Nit, and each summary ends with a suggested fix. When a review is clean, its list reads "Code review found no issues." The narrower scope and the labels apply to most models rather than all, so some may behave differently.